`token_lifetime_seconds` and the issuer's maximum lifetime are separate settings in Workload Identity Federation on Claude Platform. `token_lifetime_seconds` is a resource field that takes an integer from `60` to `86400`, defaults to `3600`, and is rejected at request time when outside that range. The issuer's maximum lifetime limits the incoming identity provider JWT: its `exp` minus `iat` must not exceed the maximum, which is 1 hour by default and configurable for each issuer in the Claude Console.